**Q: What shape is the JSON from Anthropic's messages usage report? I expected a flat list of rows with a date column.**

It is nested two levels deep rather than flat. A response from the Admin API's `usage_report/messages` endpoint contains a `data` list, and every entry in it is a time bucket, meaning one slice of the requested period. A bucket has a `starting_at` timestamp marking when it begins and a `results` list holding the usage figures. The date belongs to the bucket, so read it there and apply it to the results inside. Slicing the first ten characters of `starting_at` gives the date part. In Python, with `response` as the parsed JSON:

```python
for bucket in response.get("data", []):
    date = bucket["starting_at"][:10]
    for result in bucket["results"]:
        print(date, result.get("output_tokens", 0))
```